A help desk technician at a logistics company gets a ticket that says only "my calls are choppy." She would like to know what hardware, connection and software version the caller was using without sending back a questionnaire.

Zoom QSS (Quality of Service Subscription) includes usage metrics that cover this, alongside its quality metrics. The QSS monitoring use case in the partner-built Zoom plugin for Claude lists six. Device gives the device type and model. Network gives the network type and quality. Signaling Region is the connection region. Client Version is the Zoom client version. Audio I/O holds audio device information, and Video I/O holds camera information. The technician can read the caller's device model, Zoom version, audio device and camera from these fields.